**Paying for extra usage after subscribing through an app store**

Someone whose Claude Pro, Max, or Ultra subscription came from the App Store or Play Store may want to keep working past the plan's limits. Where in-app purchases are offered, they can do two things inside the Claude mobile app: buy usage credits and choose a spend limit. Automatic top-ups triggered by a low balance can't be set up in the app, since that option, called auto-reload, exists on the web only.